`httpx2.alias_httpx()` is the call that keeps httpx-based tracing and mocking tools working with Anthropic's Python SDK 1.0, whose HTTP layer moved from httpx to the fork httpx2. Anthropic tells anyone relying on such tools, for example OTel, Sentry or respx, to make the call at startup:

```python
httpx2.alias_httpx()
```

If the call is missing, those tools stop seeing SDK traffic, and no error appears to report the problem.